**Do documented and observed switch rules agree?**

Documented rules and live behavior line up for mid-conversation model switches with replayed `thinking` blocks on the Claude API. Behavior was seen with `prefix_mismatch_behavior` in `"drop_block"` mode and again in `"error"` mode. Two Fable models took part (`claude-fable-5` and `claude-fable-5-1`) along with two Opus models (`claude-opus-5` and `claude-opus-5-5`). The written statement of the same rules is Anthropic's Preserved thinking documentation page.